**Q: My assumption is that the below-level science worksheet from `k12-lesson-differentiation` puts the same amount of help on every task. Is that how it works?**

No. The science reference for Anthropic's `k12-lesson-differentiation` skill fades embedded scaffolds, meaning supports printed on a task itself, as the below-level worksheet goes on:

| Task | Embedded scaffolds | Pattern |
|---|---|---|
| Observation task | Up to 2 | Structured |
| Representation task | Up to 1 | Guided |
| CER task | 0–1 | Productive struggle |
| Reflection prompt | 0 | Independent |

CER stands for claim, evidence, reasoning, the task where students write their explanation. On that task a CER frame is still allowed at header level, at the top of the worksheet, since header-level features don't count as embedded scaffolds. By the closing reflection prompt, students work with no embedded support.